Choosing among Haiku, Sonnet and Opus models leaves many options for a project that reuses stored files by `file_id` through the Claude Files API. The supported Haiku IDs are `claude-haiku-4-5-20251001` and `claude-haiku-5-5`. For Sonnet, they are `claude-sonnet-4-6`, `claude-sonnet-5`, `claude-sonnet-5-5` and `claude-sonnet-5-6`. Opus has seven: `claude-opus-4-5-20251101`, `claude-opus-4-6`, `claude-opus-4-7`, `claude-opus-4-8`, `claude-opus-5`, `claude-opus-5-5` and `claude-opus-5-6`. The selected model still has to support the type of file that the request references.